**Q: We've got vaults in a few Azure regions already. If I care about speed, how do I choose one for Claude CMEK?**

Look for a vault in `northcentralus` or `eastus2`. Those two Azure regions give the lowest latency when an Azure Key Vault holds the customer-managed encryption key (CMEK) for Claude Platform or Claude Enterprise.

Location is only the latency part of the decision. The vault you pick still has to meet the CMEK requirements: RBAC authorization and purge protection set to `true`, public network access `"Enabled"`, a network default action of `"Allow"` (or `"Deny"` with Anthropic's outbound IP addresses in `ipRules`), and a Premium SKU if you want an AES key.